**Q: The re:Invent 2025 coding agent harness is Python, yet its Dockerfile installs an npm package for Claude Code. I assume the Python SDK needs it?**

That assumption is correct. Anthropic's riv2025-long-horizon-coding-agent-demo repository uses `claude-agent-sdk`, the SDK that runs Claude, for its core agent loop and tool invocation, and the project's hooks are registered there. The version requirement is:

```
claude-agent-sdk>=0.1.6
```

According to the repository's ONBOARDING.md guide, `claude-agent-sdk` requires the Claude Code CLI. The Dockerfile meets that requirement by installing the npm package `@anthropic-ai/claude-code` globally, so the command-line tool is present in the container alongside the Python package.